**Q: Security upside of self-hosted sandboxes for Claude Managed Agents?**

Anthropic's argument, made when it announced the feature in public beta on May 19, 2026, is that your existing controls are already where the work happens. A self-hosted sandbox moves an agent's tool execution inside your enterprise perimeter, on your own infrastructure or with a managed sandbox provider. Within that perimeter, network policies, audit logging and security tooling are already in place. Anthropic also says that files and repositories don't leave it. The agent loop, meaning orchestration, context management and error recovery, continues to run on Anthropic's infrastructure.